An inline agent, in Claude Managed Agents (beta), is an agent defined by a workflow, the program that the session's agent writes to run many agents. It takes its model from the session agent, which is the agent the session runs. Its system prompt comes from the workflow, and the session agent's prompt isn't used. The workflow also supplies its name and description, and the server assigns a name when the workflow leaves it out.